**Questions and answers on Zoom RTMS parameter codes**

*Where are the codes documented?* The partner-built Zoom plugin for Claude, in the GitHub repository anthropics/knowledge-work-plugins, lists them in its RTMS skill, in `skills/rtms/references/media-types.md`. The file describes the formats of Zoom RTMS audio, video, transcript, chat and screen share streams.

*What does the plugin's audio example request?*

```javascript
const audioParams = { content_type: 1, sample_rate: 1, channel: 1, codec: 1, data_opt: 1, send_rate: 20 };
```

Field by field, it asks for MEDIA_CONTENT_TYPE_RTP content, 16kHz sampling, mono, the L16 (PCM) codec, one mixed stream of all participants, and 20ms intervals, which is the recommended send rate.

*What else can audio use?* The other sample rates are 8kHz (0), 32kHz (2) and 48kHz (3). The other codecs are G.711 (2), G.722 (3) and Opus (4). Multi-stream is data option 2.

*Is changing `channel` to 2 enough for stereo?* No. Stereo (2) is supported only with Opus, so `codec` must also be 4.

*How should shared slides be configured?* Screen share accepts JPG (5), PNG (6) and H.264 (7), at SD (1), HD 720p (2), FHD 1080p (3) or QHD 2K (4). Static content calls for 1-5 fps and animations for 15-30 fps. The plugin's example for static slides is JPG in HD at 1 fps:

```javascript
const deskshareParams = { codec: 5, resolution: 2, fps: 1 };
```

*Which numbers identify transcript languages?* The reference lists these common IDs: Chinese (Simplified) is 4, Chinese (Traditional) is 5, English is 9, French (France) is 13, German is 14, Japanese is 20, Korean is 21 and Spanish is 28.